Concert tickets are sold through a PHP site whose assistant checks seat maps on request. Sometimes the seat-map call throws. The developer wants to read each failure and swap in a more helpful message before Claude sees it, but nothing in the loop hands the result over.

That matches how the PHP SDK's tool runner (beta) behaves. It does not currently expose tool results before appending them to the conversation. When a tool's `run` closure throws, the runner catches the exception and sends it to Claude automatically as a tool result with `is_error: true`, the flag that marks a failed call.

Inspecting or replacing that error content takes the manual `pushMessages()` pattern, the same one PHP uses for modifying tool results. If the goal is only a record of why the call failed, catch and log the exception inside the closure, because the PHP SDK doesn't log failed tools.